**Questions and answers about the course "Building with the Claude API"**

*What is it, and will it stay available?*
It is a Claude Academy course that spans working with Anthropic models via the Claude API: prompting, tool use, RAG (retrieval-augmented generation), agents, MCP (Model Context Protocol) and production patterns. It is retiring soon.

*How large is it?*
There are 67 lessons and 8 quizzes, the duration is 9 hours, and a completion badge is offered.

*What do I need beforehand?*
Bring an Anthropic API key, proficiency in Python, and a basic grasp of handling JSON data.

*I have never called the API. Where do I begin?*
Begin with "Accessing Claude with the API", the part devoted to fundamentals. It takes you through authentication, basic requests, managing conversations, system prompts and generating structured output.

*Does the MCP material cover servers or clients?*
Both are covered. The course describes MCP as the protocol for building modular AI applications, and its purpose here is standardized integration of tools and resources. You define custom tools and resources, implement servers and clients, and handle the integration lifecycle in full.

*Is Claude Code included?*
Yes, it appears in "Anthropic apps - Claude Code and computer use". Claude Code is shown as a tool that speeds up development workflows and automates development tasks.

*How does Computer Use differ from Claude Code?*
Computer Use is for UI automation, meaning that it automates interactions with a user interface, whereas Claude Code serves development work. The part that presents the two tools also includes patterns for integrating MCP.